**What unit is `size` on an MCP resource link?**

*I figured `size` on a `resource_link` was either a token count or the length of the base64 string. Which is it?*

Neither. In the Model Context Protocol 2026-07-28 schema, the `size` field of a `ResourceLink` is a number giving the size of the raw resource content in bytes, measured before base64 encoding and before any tokenization. For a binary file, report the bytes of the original data rather than the length of its encoded form.

The field is optional and is supplied if the size is known. Hosts can use it for two purposes: displaying file sizes and estimating how much of the context window a resource would use.